A travel-itinerary service routes requests among three Claude models and never sets anything beyond the model name. Its engineer wants to know what each one does when left alone and how recent its knowledge is.

| Model | Thinking | Default effort | Knowledge cutoff |
|---|---|---|---|
| Claude Fable 5.2 | Adaptive (always on) | `high` | Jun 2026 |
| Claude Opus 5.6 | Adaptive (always on) | `medium` | Oct 2026 |
| Claude Haiku 5.5 | Adaptive | `medium` | Jun 2026 |

Adaptive thinking lets the model decide how much to think, steered by the effort parameter. It is marked always on for Claude Fable 5.2 and Claude Opus 5.6, but not for Claude Haiku 5.5. Default effort is the value the Claude API uses when none is sent, so only Claude Fable 5.2 starts at `high`. The cutoff is the date through which knowledge is most extensive and reliable, and Claude Opus 5.6 has the latest of the three.